Dev, a podcast producer, thinks best while pacing around his studio. He wants to talk his episode ideas through with Claude instead of typing them on his Mac, and he wonders what actually reaches Claude when he speaks.

Voice dictation in quick entry, the Claude Desktop on Mac feature that reaches Claude from any app, suits this. It turns his speech into text in real time, and that transcribed text is what is sent to Claude as part of the message, the same as anything he types. Dictation needs macOS 14 or later and the Speech recognition permission, and its shortcut is off by default because it takes over Caps Lock. After enabling it, Dev presses Caps Lock, speaks while his words appear, presses Caps Lock again, reviews the text and clicks the arrow to send it.